**Change request review: risk detection on a Kubernetes cluster**

*System:* self-hosted Claude Managed Agents server on Kubernetes.

*Author's summary:* Risk detection, which checks agent sessions and emails about flagged ones, is missing from the console. The startup log has `lacks privileges`. I propose four changes.

**Proposal 1: fill in `migrate.grantTo` with the name of the role that owns the tables.**
Changes requested. The log text means that the servers' database role needs privileges on the new tables, so `migrate.grantTo` in the values file takes the name of the servers' role. Apply the change afterward. The same fix covers a startup log that says `could not be checked`.

**Proposal 2: add a separate manual step to rerun the migration.**
Not needed. On Kubernetes, applying the change runs the migration. That is also the remedy for `the database has not applied`, should that text appear in the startup log.

**Proposal 3: deal with `risk_detection.serve`, which is `false`.**
Remove it from the settings file and apply the change. The author asked about `CMA_RISK_DETECTION__SERVE`; deleting that line from `.env` is the extra step for Docker Compose deployments.

**Proposal 4: set `console.url`.**
Approved. Earlier risk detection emails had no link to the console, and setting `console.url` and applying the change addresses that. Use an `https` address with no path.

*Reviewer's closing check:* After the rollout, read the startup log for `risk_detection.serve stays off`. That line has a different cause from anything in this request. It appears on a server set up for several tenants or to reject calls with no workspace, where risk detection is off.